**Q: When I show a diff in html-plan's `doc-code`, I can skip the "sketch" label, correct?**

Correct. The html-plan skill asks for "sketch" in the `title` when a `doc-code` block holds code that does not exist yet, but a diff is already a proposal, so it needs no such label.

To show a change to existing code, add `diff` and `file="path"` to the `doc-code` element and paste unified-diff lines. The gutter, the column of line numbers, is numbered by either `start="N"` or an `@@ -a,b +c,d @@` header. Two rules apply: each block covers one file, and lines are never cut out of the middle of a hunk.